The `[PROVISIONAL]` tag marks output that the use-case-triage skill in Anthropic's claude-for-legal privacy-legal plugin produced in provisional mode, the run on generic defaults. Claude is told to put the tag on the reviewer note and on every finding block, and to append this closing note:

> "That was a generic run against default assumptions. Run `/privacy-legal:cold-start-interview` to get output calibrated to YOUR practice — your regulatory footprint, your privacy policy commitments, your risk appetite. 2 minutes."